A district technology lead is deciding whether to recommend a tool to math teachers and asks what a teacher receives if the projected version of a quiz fails to build. For the k12-check-for-understanding skill, part of Anthropic's anthropics/k12-teacher-skills repository, the fallback is written into `rendering/claude-artifact.md`, the instructions for making a formative check as a slide deck.

If the deck can't be created or written, the skill tells Claude to write both `.html` files as `references/output.md` says. That reference document holds the file names, styles and HTML templates for delivering the check as files. The skill adds a second instruction for this case: Claude is not to mention slides. A teacher in that situation is therefore meant to get the two `.html` files, with no talk of a deck.